**Response ended mid-sentence with `stop_reason: "max_tokens"`, yet most of my task budget was unspent. Bug?**

That is expected. The task budget (beta on the Messages API, header `task-budgets-2026-03-13`) is an advisory allowance for the full agentic loop, and it doesn't replace `max_tokens`. The `max_tokens` parameter is still the enforced output limit: a hard cap on the tokens generated in each request. Once a request reaches it, the response is truncated with `stop_reason: "max_tokens"`, however much budget is left.

Check the value against your effort setting. At `xhigh` or `max` effort, set `max_tokens` to at least 64k so that Claude has room to think and act on each request.